Marisol's organization has a Business Associate Agreement (BAA). Her script tries to change a Workspace, gets HTTP 400 back, and leaves the Workspace exactly as it was. The response body shows `baa_confirmation_required` in `error.details.error_code`.

The Claude API's Update Workspace endpoint (`POST /v1/organizations/workspaces/{workspace_id}`) returns this code because the organization has a BAA, which does not cover Enterprise Frontier Safeguards. The request changed nothing, so there is no partial update for her to clean up.

The way forward is outside the script. Marisol makes the change in the Claude Console, and there she confirms that no protected health information (PHI) will be sent to the Workspace. Her script can treat this code as a signal to hand the task to a person with Console access.